**Briefing for design teams: what shapes feedback from the design-critique skill**

Three parts of the design-critique skill, in the Design plugin of Anthropic's knowledge-work-plugins repository, bear on the feedback a team receives: the principles the skill sets, the information users provide, and the tools that are connected.

**Principles for the feedback.** The skill lists five. Feedback should be specific, so "The CTA competes with the navigation" (CTA meaning call to action) is preferred to "the layout is confusing". It should explain why, by linking each point to design principles or user needs. It should propose solutions instead of stopping at problems. It should include positive observations about what works. Finally, it should match the stage of the design, because early exploration and final polish get different feedback.

**What users can add.** The skill offers three tips. Sharing context, as in "This is a checkout flow for a B2B SaaS", helps make the feedback relevant. Specifying the stage supplies what the fifth principle depends on. Asking for a focus, as in "Just look at the navigation", yields more depth on that one area.

**Connected tools.** Two further sets of instructions are conditional on connectors, the links between Claude and outside tools. When a design tool is connected, the skill tells Claude to pull the design directly from Figma, inspect components, tokens and layers, and compare it against the existing design system for consistency. When a user feedback tool is connected, the skill tells Claude to cross-reference design decisions with recent user feedback and support tickets.